**Q: I rewrote a good chunk of what Claude drafted and threw out one of its conclusions. Should my disclosure mention that, or is it beside the point?**

Mention it. "What you changed" is one of the five elements of an AI diligence statement, the note that acknowledges AI's role in your work and your responsibility for the result. This element records where you applied your own expertise to revise AI-generated content, add to it, or override it. Your rewrite counts as revising, and discarding the conclusion counts as overriding. Of all the parts of the statement, this is where your professional judgment is most visible to the reader.